**Claude for Intune**

Claude for Intune is a managed version of the Claude iOS app, built for organizations on an Enterprise plan that manage mobile devices with Microsoft Intune. That includes organizations whose employees work from their personal iPhones and iPads. It is not a mode of the standard Claude app: the two are separate apps, and each has its own App Store listing. In the App Store, Claude for Intune appears under the shorter name "Claude Intune".